**Q: New IdP is connected and groups look fine, but our Claude org still says "Invite only". Did I miss something?**

One step remains: re-enabling provisioning, which is the last part of switching the identity provider (IdP) for a Claude or Claude Console organization. "Invite only" is the provisioning mode set earlier in the migration to stop SCIM from automatically managing users.

On the "Identity and access" page, select one of these as the provisioning mode:

- "Approve automatically (JIT)"
- "Sync with SCIM"

Then click "Save Changes" to apply it. This step is done only if applicable to your setup. Require SSO is a separate setting: if you required single sign-on before the switch, it stays off until you turn it back on after testing the new connection.